**Worked Example: A Quarter-End Review with LinkedIn Ads Skills by PaidSync.ai**

Suppose a marketer must report on last quarter's LinkedIn advertising and has added LinkedIn Ads Skills by PaidSync.ai, a plugin from the Claude marketplace for LinkedIn Campaign Manager. One possible sequence follows.

**Step 1: Choose the data route.** The skills accept exports from Campaign Manager, or they can work live through the PaidSync connector bundled with the plugin. The marketer picks the live route, noting the listing's statement that the skills ask for approval before any change.

**Step 2: Audit the account.** The marketer runs `linkedin-account-audit`, which reviews the account end to end. It begins with conversion tracking and also covers campaign groups and objectives, targeting and audience size, Audience Network and Audience Expansion, and bid strategy.

**Step 3: Look more closely at tracking.** Wanting more detail on conversions, the marketer turns to `linkedin-conversion-tracking-check`. This skill asks whether LinkedIn's counts match what the business itself treats as a conversion. It verifies that the Insight Tag and Conversions API are in place, then confirms that each conversion is enabled, typed, valued and linked to the right campaigns.

**Step 4: Write the report.** Finally, `linkedin-results-recap` produces a plain-words account of the quarter. It measures spend, leads and website conversions against the target and against the prior period, says what drove the changes, and identifies which campaigns, ads and audiences were behind them.